**Vague error while saving EFS storage: it just says workspace settings failed to update. Should I tear down the bucket and rebuild?**

No, the first step is much smaller. In Enterprise Frontier Safeguards (EFS, in beta), a workspace has two storage settings that point at your own Amazon S3 bucket: **Sealed Safety Data storage** and **Safety Case and Transcript storage**. When the error says only that workspace settings failed to update, check in the Claude Console that your bucket is still selected under both settings, then save again. Handle an error saying that Anthropic can't check the bucket's setup the same way. If the error comes back on the second save, contact your Anthropic account team.